**Why Claude Agent SDK output arrives in whole blocks**

An application built on the Claude Agent SDK may show no text for a while and then receive an entire block at once. That is the default behavior. The SDK waits until Claude completes a non-empty content block, whether text or a tool call, and then hands it over as a complete `AssistantMessage`. To see text and tool calls build up as they are generated, enable partial message streaming, which is off unless you request it.